# Secret Token or Verification Token: Two Keys Compared in Zoom Team Chat

Two of the `.env` settings for a Zoom Team Chat app deal with verification, and their names are similar. The environment variable reference in the team-chat skill of the partner-built Zoom plugin, found in Anthropic's knowledge-work-plugins repository, treats them differently.

| | `ZOOM_SECRET_TOKEN` | `ZOOM_VERIFICATION_TOKEN` |
| --- | --- | --- |
| Required | Recommended | Legacy only |
| Used for | Event/webhook signature verification | Legacy verification path |
| Where to find | Zoom Marketplace -> Event Subscriptions -> Secret Token | Zoom Marketplace legacy fields (older apps) |

The secret token is the key for checking the signature on an event or webhook, a webhook being an event notification delivered to the app. Its value comes from the Event Subscriptions area of Zoom Marketplace. By contrast, the verification token belongs to the legacy path, and its value sits among the legacy fields that Zoom Marketplace has for older apps.

On the choice between them, the Zoom plugin's reference has one note: "Prefer secret-token signature verification over legacy verification token."

Both keys are part of the reference's list of six standard `.env` keys for a Team Chat app. The four others are `ZOOM_CLIENT_ID`, `ZOOM_CLIENT_SECRET`, `ZOOM_REDIRECT_URI` and `ZOOM_BOT_JID`. In the table's order, `ZOOM_SECRET_TOKEN` is fifth and `ZOOM_VERIFICATION_TOKEN` is sixth, and neither is marked as unconditionally required.